# Troubleshooting List Compliance Groups Integrations

These entries cover scripts that call `GET /v1/compliance/groups`, the List Compliance Groups endpoint of the Claude API.

**A group you expected is missing from the results.** Look at `has_more` in the response first. When it is true, further records exist past the ones you received, and the token in `next_page` goes into the `page` parameter of your next request. Then check whether the script sets `name_prefix`. That optional string filters groups by the start of their names, and its default is `""`, so a leftover value from testing may be narrowing the list.

**The script crashes while looping over a group's roles.** The `roles` field normally holds an array of the role IDs assigned to the group, with entries like `rbac_role_01SGBg3kEnZrdsVR2QmyJbvD`. It can also be null, so test for null before iterating.

**Date parsing throws an error on some groups.** Both `created_at` (when the group was created) and `updated_at` (when it was last updated) are RFC 3339 date-time strings, for instance `2025-03-12T18:22:41.123456Z`. Either may be null. Guard each field separately and confirm that the parser handles fractional seconds.

**You are unsure which headers the call needs.** The `anthropic-version` header is a required string, so verify that your HTTP client really sends it. The `x-api-key` header is an optional string, and its absence alone does not make a request incomplete.